Four cases may be checked at runtime without special justification: a `null` check on an optional value, a value deciding a security or permission question, a tool runner parsing a model's tool input into its declared type, and a read into an error body that may not be an object and would otherwise throw. Elsewhere, types are left to the type checker unless the code can't proceed, and a new `typeof` or `instanceof` needs a PR description naming the real input reaching it and whether the SDK checks that value elsewhere. The `CLAUDE.md` of `anthropic-sdk-typescript` calls the rule "Parse, don't validate."